# A conversation about IAM coverage in the Claude Console (Claude Platform on AWS)

**Reviewer:** If I tighten the IAM actions on a role, does that lock down the whole Claude Console for Claude Platform on AWS?

**Engineer:** Only the traffic that passes through the AWS gateway, because that is where IAM actions are checked. Anything else reaches Anthropic directly and bypasses those checks.

**Reviewer:** Which pages are fully covered?

**Engineer:** **Files**, **Skills**, **Batches**, **Sessions**, **Environments**, **Credential vaults**, **Memory stores**, and **Webhooks** all read and write through the gateway. So does the **Encryption keys** section of the Data retention page.

**Reviewer:** And which ones sit outside it?

**Engineer:** **Usage**, **Cost**, **Logs**, **Spend limits**, and the **HIPAA compliance** card. Console roles still apply there. **Logs** and the HIPAA card need Admin, for instance.

**Reviewer:** That leaves some pages unaccounted for.

**Engineer:** Five are mixed. Two mostly use the gateway: **Workspaces**, apart from spend limits, and **Agents**, apart from the **Observability** tab. Three mostly don't: **Rate limits** sends only the **Request higher limits** button through it, **Agents overview** only the list of agents, and **Compliance** only the **Compliance API** toggle.

**Reviewer:** What does that mean for people monitoring Claude Managed Agents?

**Engineer:** The session counts, error rates, and active time on **Agents overview** aren't subject to IAM action checks, and neither are the session analytics on an agent's **Observability** tab. Agent sessions and their event history live on **Sessions**, which IAM actions do govern.